**Worked Example: A Revenue Analysis With WisdomAI in Claude**

The Claude marketplace listing for the WisdomAI plugin gives five uses, each with a sample prompt. Arranged as one analyst's session on EMEA revenue, they run as follows.

**See what is available.** The analyst first checks which data and metrics are open to them: "What data do I have access to, and which metrics are defined for finance?"

**Ask a question of governed business data.** The first analytical prompt is specific: "How did Q3 net revenue track against plan in EMEA?"

**Follow up in the same line of analysis.** The next prompt builds on the previous answer: "Break that down by segment and show the last 4 quarters"

**Investigate an open-ended question end to end.** The analyst then asks something broader: "We missed plan in EMEA last quarter. What drove it, which segments and accounts moved most, and what should we watch going into Q4?"

**Trace an answer to its definitions and sources.** Finally the analyst asks where the figure came from: "Which definition of net revenue was used, and what data did it come from?"

The order above is one possible arrangement of the five uses. The tracing prompt connects to a claim in the WisdomAI listing that every answer rests on governed definitions, enterprise data and visible sources. The two halves of that prompt ask for the definition that was applied and the data behind the result. According to the listing, this grounding is what makes a WisdomAI answer trustworthy enough to run a business on.